A developer using prompt caching in the Claude Messages API can have the cache marker placed automatically, without choosing a content block by hand. The API then finds the last cacheable block in the request and marks that one. This behavior is requested with the top-level `cache_control` field in the body of `POST /v1/messages`, which is optional and has the same name as the `cache_control` field found on individual content blocks.